While tidying last season's usage data, a studio administrator tries to split full-project reads into two columns: people who pulled the data directly, and requests that only made the files available for rendering. Every record carries the same label.

The split cannot be made from that label. In the Compliance API activity `design_project_viewed`, the `surface` value "project_data" means a Claude Design project's full contents were read or made readable, and it covers two cases. One is a direct data read, which also includes the project's conversations when the reader's access extends to them. The other is a render-token request, which exposes the project's files for the token's lifetime. The two share this value and are not distinguished.

She should report them as one category. The activity type is retired, so `GET /v1/compliance/activities` returns it only for reads that occurred while it was active.